Raúl manages rental properties and wants Claude to pass a contractor's email, with its PDF quote attached, along to the building owner. Claude's Microsoft 365 connector can't complete that request. It has three limits around attachments: Claude can't attach files to drafts it creates, it can't forward a message that has attachments, and it can't send a draft that has attachments. The contractor's message falls under the second limit, so Raúl forwards it from Outlook himself. The same goes for a draft carrying a file, which he must send from Outlook. Where write actions, the connector's ability to make changes in Microsoft 365, are available for his account, he can still ask Claude to draft or send mail that involves no attachments.